The condense_part prompt in Anthropic's Clinical Trial Forecast skill has Claude compress the prose of a report part into bullets. Each bullet is one full sentence of 18 to 30 words, and numbers keep their conditions and citations. Sentences must never be squeezed into fragments or parenthetical number stacks. For layout, every list item goes on its own line and a blank line precedes the list, because an inline " - item - item" run does not render.